A document content block in the beta Claude Messages API has `type: "document"` and a `source` in one of five forms:

- Base64 PDF: `type: "base64"`, `data`, `media_type: "application/pdf"`.
- Plain text: `type: "text"`, `data`, `media_type: "text/plain"`.
- Content blocks: `type: "content"`, with `content` as a string or an array of text and image blocks.
- PDF URL: `type: "url"`, `url`.
- File: `type: "file"`, `file_id`.

```json
{"type": "document", "source": {"type": "url", "url": "https://example.com/report.pdf"}}
```